Volunteers at a city transit-data project want one helper that handles their GitHub repository and also has general working tools. A contributor asks what the whole definition looks like in Java.

Claude Managed Agents (beta) covers this with one `client.beta().agents().create` call in the Anthropic Java SDK. It carries a name, the model `claude-opus-5-6`, one `addMcpServer` declaration for GitHub's MCP server (an outside tool server), and two `addTool` calls: the agent toolset, `BetaManagedAgentsAgentToolset20260401Params`, and the MCP toolset.

```java
var agent = client.beta().agents().create(AgentCreateParams.builder()
    .name("GitHub Assistant")
    .model(BetaManagedAgentsModel.of("claude-opus-5-6"))
    .addMcpServer(BetaManagedAgentsUrlMcpServerParams.builder()
        .name("github")
        .url("https://api.githubcopilot.com/mcp/")
        .build())
    .addTool(BetaManagedAgentsAgentToolset20260401Params.builder()
        .defaultConfig(BetaManagedAgentsAgentToolsetDefaultConfigParams.builder()
            .permissionPolicy(BetaManagedAgentsAutoPolicy.builder().build())
            .build())
        .addConfig(BetaManagedAgentsWebFetchToolConfigParams.builder().enabled(false).build())
        .addConfig(BetaManagedAgentsWebSearchToolConfigParams.builder().enabled(false).build())
        .build())
    .addTool(BetaManagedAgentsMcpToolsetParams.builder()
        .mcpServerName("github")
        .build())
    .build());
```

Agents are persistent, so this call runs once during setup and the ID is stored for later sessions. GitHub credentials stay out of it; each session attaches a vault that holds them.